A tutoring app on its twentieth turn would ordinarily send all the earlier turns to Claude again. One beta option in the Messages API lets it transmit just the student's latest message while the API holds the rest of the conversation. The app can't discard its own transcript, though, because what the API holds is kept on a best-effort basis and for a short time only. The option is called message threads.